Ten minutes before a client demo, Amara wants a fast check of her consultancy's Android app, which embeds Zoom meetings for coaching sessions. Yesterday's build misbehaved once, and she has no time to reread nine documents.

The zoom-meeting-sdk-android skill, part of the partner-built Zoom plugin in anthropics/knowledge-work-plugins, includes a file made for short windows like this. Under its Operations heading it lists `RUNBOOK.md`, described as a "5-minute preflight and debugging checklist." A preflight is a check made before running something, so the file serves both ahead of a run and when an Android Zoom Meeting SDK integration is failing.

`RUNBOOK.md` sits beside the skill's `SKILL.md` in `partner-built/zoom-plugin/skills/meeting-sdk/android/`. It is listed apart from the skill's numbered reading order, which ends with a separate file, `troubleshooting/common-issues.md`.